**Scope of `permissions.defaultMode` in Claude Code**

`permissions.defaultMode`, the key that picks the permission mode for new Claude Code sessions, can go in any settings file: user, project, local, or managed. Two values are exceptions. `auto` and `bypassPermissions` don't take effect from project settings (`.claude/settings.json`) or local settings (`.claude/settings.local.json`), so set them in `~/.claude/settings.json` instead. Before Claude Code v2.1.257, `bypassPermissions` took effect from any file.